**The prefix check and edits to async history**

The prefix check, part of preserved thinking in the Claude Messages API, can fail when an async tool conversation's history is altered. One risky edit is changing a result that precedes a response with a thinking block. Another arises after a compaction summary: dropping or editing a call that was still running at that point, or that call's latest result before it. These are examples, not a complete list. The outcome of a failed check depends on the model.